Zscaler's integration with the Claude Compliance API provides deep visibility and granular control over every Claude prompt that an enterprise user creates. The Compliance API is the interface through which security platforms such as Zscaler monitor Claude activity. One limit applies: the API exposes conversation content for Claude Enterprise, but prompts and model responses are not available through it for the Claude Platform, where it offers activity feed events.